Nothing much happened when a developer added two history-reducing steps to a bakery chain's supplier-email agent, which handles a small batch each morning. Anthropic saw a similar outcome on its 20-issue triage job, run on Claude Sonnet 5 on August 19, 2026, with prompt caching and input trimming already on and a baseline of $0.42 USD a run.

Compaction was set to trigger at 50,000 input tokens. It ran only once, near the end of each run, and cost 7% less, which is under the 10% that the comparison counts as a change. The prune, which rewrites search results over a 2,000-character threshold, rewrote nothing, because no result was that long.

Two checks help explain the bakery agent's flat bill: how late in a run the compaction trigger is reached, and whether any search result exceeds the prune's threshold.